**TypeScript rules in the `backend-conventions` skill**

The `backend-conventions` skill, a sample `SKILL.md` file in the `coding-agent` example of the GitHub repository anthropics/terraform-provider-anthropic, begins its list of house rules with TypeScript. The rule reads:

```markdown
- TypeScript: strict mode, no default exports, zod at every trust boundary.
```

Three instructions are packed into that line. The agent is to write TypeScript in strict mode, to avoid default exports, and to use zod at every trust boundary. According to the skill's description, these rules for the backend monorepo apply to every change and review.